**Q: Here's something odd. Claude couldn't open a meeting invitation in Outlook because of its label, but it described the same meeting from my calendar without any trouble. Is our setup broken?**

Your setup is behaving as designed. The sensitivity label list on Claude Desktop's local Microsoft 365 connector (the `sensitivityLabels` field, which lists Microsoft Purview labels to block) covers Outlook email but not calendar events. A calendar event isn't blocked even when its invitation is blocked as an email, which is exactly what you saw.

Calendar events belong to a group of Microsoft 365 content that the list leaves alone. The others are Teams messages, SharePoint site pages, SharePoint list items, and meeting transcripts.